Midway through planning a product launch, a marketing lead named Daniel posts a question for his two teammates in their small Slack conversation. Claude answers, although Daniel never typed its name. He asks whether something is misconfigured.

This is the described behavior of Claude Tag in a Slack group DM, a direct message among several people. According to Anthropic's Claude changelog entry of October 2, 2026, Claude reads every top-level message in the group DM and may reply without a mention. A top-level message is one posted in the main conversation rather than inside a thread. Daniel's question was such a message, so Claude read it and could respond.

Mentioning @Claude with a request is how the work starts, after Claude has been added as one of the people at the group DM's creation. A mention is not required for Claude to read top-level messages or to reply.